# What the Enterprise Admin Console governs for Claude for Microsoft 365

Claude for Microsoft 365 is the Claude add-in for Excel, PowerPoint, Word, and Outlook. When members sign in from it to an organization managed in the Enterprise Admin Console, its settings come from the console. The Office Agents page controls Office apps, features, document access policies, and skills. The add-in also uses the console's model list, its OpenTelemetry collector, and some of its MCP servers. The collector and those servers must allow CORS (cross-origin requests).

Skills are listed under "Skill bundles", which accepts up to 200 entries, and the add-in's own limits on skill downloads apply in addition. A pre-signed Amazon S3 URL is refused because it contains an AWS access key ID. A skill file kept on S3 has to be served through a URL without a key ID, such as an Amazon CloudFront URL.

A second ceiling covers everything together. The console stores no more than 256 KiB for the whole configuration, and Claude Desktop settings and permission policies count toward it. Long skill URLs and descriptions can exhaust that space before the list reaches 200 skills. A save that exceeds it fails with "The configuration as a whole: Must be at most 256 KiB as JSON.", whichever setting was being edited. Shortening skill URLs or descriptions, or removing skills, lets the save succeed.

The Office Agents page also holds the switch "Allow sign-in from the Claude add-in". An admin ends add-in sign-in by turning it off and selecting "Save changes", after which members see "Claude isn't available for your organization here".